**Q: I'm writing a helper around `client.Beta.Messages.Create`. It hands back a `BetaMessage`, so what type do I build for the request? Surely something with the same prefix?**

The two names don't mirror each other. In the Anthropic 13.1.0 C# package for the Claude API, the request class for the beta call is simply `MessageCreateParams`, taken from `Anthropic.Models.Beta.Messages`. Only the response side of this call, `BetaMessage`, has the prefix.

```csharp
using Anthropic.Models.Beta.Messages;

var betaParams = new MessageCreateParams
{
    Model = "claude-opus-5-6",
    MaxTokens = 16000,
    Messages = messages,
};
BetaMessage resp = await client.Beta.Messages.Create(betaParams);
```

What makes it the beta class is its namespace. `Anthropic.Models.Messages` defines another `MessageCreateParams` for `client.Messages`, and importing both namespaces makes the name ambiguous (CS0104).